An administrator who wants Claude Code to stop using the prompt cache across a whole organization does it through managed settings. Claude Code normally handles caching automatically, so that each turn fully processes only what changed since the previous request. Turning it off gives up that speed and cost benefit, and is occasionally useful when debugging caching behavior with a specific model or provider. The setting to apply is the environment variable `DISABLE_PROMPT_CACHING`, given the value `1` in managed settings. It covers all models.